Avoiding a 30-day retention period on Claude Opus 5.6 means qualifying for Zero Data Retention (ZDR) on that model; without qualification, the requirement stands. Check any Legacy ZDR arrangement you hold, because if the model can be used under it you might need nothing further. The other route, open to organizations that are eligible for it, is the beta Enterprise Frontier Safeguards (EFS).